**I heard Anthropic may add its own tokens to what Claude's token counter reports. Am I paying for tokens I never wrote?**

You aren't. Counts from Claude's token counting endpoint (`messages/count_tokens`) might include tokens that Anthropic adds automatically for system optimizations. Those system-added tokens are not billed. Billing reflects only the content you supply.

In practice, the `input_tokens` value from the endpoint can include tokens that never appear on your bill, so don't treat it as an exact statement of billable input. The count is also an estimate, and the input tokens actually used when you create the message might differ from it slightly.